`500` and `503` share one recovery procedure in the Claude Tag API, a beta for Claude Enterprise organizations. A `500` is an internal error, and a `503` is usually temporary. For either, resend the request unchanged, using exponential backoff (a longer wait after each failure), and cap the number of attempts. The procedure has exceptions: it doesn't cover a request that creates a Bundle, nor a request for a Bundle's repositories or plugins.